**`exclude_deleted_users`**

`exclude_deleted_users` is a query parameter of the Claude for Government Analytics API (beta). Set to `true`, it leaves out the usage of members who are now deactivated or who now belong to another organization, and totals drop as a result. It requires `group_by[]=actor`, which splits the rows by member.

```
starting_at=2026-10-31T00:00:00Z&group_by[]=actor&exclude_deleted_users=true
```